An API developer has just unloaded everything he knows about a versioning change and says he is done. He has little time and dreads writing long replies to follow-ups. In Anthropic's doc-coauthoring skill, part of the anthropics/skills repository, the next step comes when the user signals that the initial info dump is finished, or after substantial context has been provided: Claude generates 5-10 numbered clarifying questions based on gaps in the context.

The skill has Claude tell him he can answer in shorthand, for example:

```
1: yes, 2: see #channel, 3: no because backwards compat
```

He can also link to more docs, point to channels to read, or just keep info-dumping. The skill's standard is whatever is most efficient for him.